**Connected Sheets and Claude for Google Workspace**

Connected Sheets tabs, which hold live BigQuery data in Google Sheets, cannot be read or edited by Claude for Google Workspace, the beta Claude sidebar. The workaround is to move the data into an ordinary tab first. In Google Sheets, use Data, Data connectors, Extract to pull the rows into a regular tab, and then ask Claude to work on that tab.